# Design note: behavior that shifts after upgrading self-hosted Claude Managed Agents from 0.14.0 or 0.15.0

Some changes in an upgrade of self-hosted Claude Managed Agents to 0.20.0 concern how agents, sessions, and clients behave afterward. This note collects four of them so that each gets a deliberate decision.

**Sandbox lifetime (Kubernetes, from 0.15.0 or earlier).** An agent may start a process and leave it running. The old default for `sandbox.idleTimeout` was `30m`, while newer releases end an idle sandbox and its processes after roughly 5 minutes. If agents leave processes running, put `30m` in each sandbox values file.

**Web access (from 0.14.0 or earlier).** `web_search` and `web_fetch` are no longer on by default. The effect depends on the agent. One that names either tool and keeps it on is unable to start sessions. The rest simply lose the tools, and no error reports it. Turn on web tools if agents use them.

**Individually paused sessions (from 0.14.0).** A pause placed on a single session in 0.14.0 doesn't keep it stopped through the upgrade, and the session can run again. The way to hold it is to pause its agent beforehand. That control is coarser, because all of the agent's sessions stop.

**Network reach (Docker Compose, from 0.14.0 or earlier).** Port 8400 now accepts connections only on `127.0.0.1`. A deployment with clients on other machines needs a TLS proxy running on the Docker host in order to keep serving them.